# Tutorial: Giving a Recipe-Editing Agent a House Style (Python)

A cooking site wants its Claude Managed Agents editor to follow one style guide in every session. A memory store (public beta), a persistent collection of small text files, can hold the guide. The Python SDK sets the `agent-memory-2026-07-22` beta header on `client.beta.memory_stores.*` calls. Adding `managed-agents-2026-04-01` to those calls returns a 400.

First create the store and, as an optional step, load the guide before any session runs:

```python
store = client.beta.memory_stores.create(
    name="House Style",
    description="Style rules for published recipes.",
)

client.beta.memory_stores.memories.create(
    store.id,
    path="/units.md",
    content="Give weights in grams and oven temperatures in Celsius.",
)
```

`store.id` goes first, as a positional argument. Repeating the second call returns `409` with `memory_path_conflict_error`, because `/units.md` is now taken, and the error names the existing memory in `conflicting_memory_id`.

Next, start a session with the store attached:

```python
session = client.beta.sessions.create(
    agent=agent.id,
    environment_id=environment.id,
    resources=[
        {
            "type": "memory_store",
            "memory_store_id": store.id,
            "access": "read_only",
            "instructions": "This session edits baking recipes. Read units.md first.",
        }
    ],
)
```

Only `type` and `memory_store_id` are required. The example sets `access` because the default is `"read_write"` and the editor should only consult the guide. A cloud sandbox enforces `"read_only"` at the filesystem level; on a self-hosted sandbox `bash` can still alter the local copy.

The `instructions` text adds guidance for this one session on top of the store's `name` and `description`. Its limit is 4,096 characters, so the style rules themselves stay in memories.